A Claude Tag bundle makes its GitHub repositories usable only in channels where the bundle applies. A repository granted in a bundle that doesn't apply to a given channel isn't reachable there. To see whether it reaches the channel, open the channel's page from the **Channels** tab under **Claude's access** in **Organization settings > Claude Tag**, and look for the repository in that page's **Claude's access** table.